**Q: What goes in the request when I open a new PagerDuty incident over the API?**

Send `POST /incidents` with a `From:` header, which this call requires. As documented in the pagerduty-api reference of Anthropic's claude-tag-plugins repository, the body is an `incident` object with `"type":"incident"`, a `title`, an `urgency`, an `incident_key` and a `body` of type `incident_body` that holds `details`. Related objects are given as references, each an `id` plus a type: `service_reference`, `priority_reference`, `escalation_policy_reference`, and `user_reference` inside `assignments[].assignee`.

```json
{"incident":{
  "type":"incident",
  "title":"...",
  "urgency":"high",
  "service":{"id":"...","type":"service_reference"},
  "priority":{"id":"...","type":"priority_reference"},
  "escalation_policy":{"id":"...","type":"escalation_policy_reference"},
  "assignments":[{"assignee":{"id":"...","type":"user_reference"}}],
  "body":{"type":"incident_body","details":"..."},
  "incident_key":"..."
}}
```